Supermetrics Marketing Analytics, a plugin in the Claude marketplace, lets users query data, analyze performance and manage ad campaigns across 200+ platforms, according to its listing. The listing also names the areas the plugin covers: advertising, analytics, social media, CRM (customer relationship management), ecommerce and email marketing. The 200+ figure is the listing's own count.